The Admin API sets the eligibility rules for the Rate Limits API on Claude Platform, because the rate limit endpoints are part of it. Organizations on the claude.ai Team plan don't have the Admin API. An individual Claude Console account can't create an Admin API key; it must first set up an organization on the Organization settings page, `platform.claude.com/settings/organization`, in the Console. A company that has a Claude Console organization already can use the Admin API, rate limit endpoints included, with that organization.